Because a Discord bot token is a credential, Claude Code's Discord plugin tightens permissions on the file that stores it:

```bash
chmod 600 ~/.claude/channels/discord/.env
```

That step follows three others: trimming whitespace from the token, running `mkdir -p ~/.claude/channels/discord`, and writing an unquoted `DISCORD_BOT_TOKEN=` line into `.env`, either new or updated, while keeping the file's other keys. The user then sees the no-argument status so they know where they stand. This sequence is what the `/discord:configure` skill specifies when it receives a token.